"Include sensitive topics in memory" is an opt-in setting in the Claude apps, found in Settings > Your Claude (Settings > Memory in the older Settings layout). Turning it on lets Claude's memory store subjects it skips by default, such as health, race, ethnicity, religious beliefs, politics, gender identity and similar areas. The setting can also be switched on from a one-time notice that Claude shows in chat the first time it declines to save a memory because the memory referenced a sensitive topic.